**Configuring a FileChanged hook**

A `FileChanged` hook in Claude Code names the file to watch in `matcher` and the handler in `hooks`. This configuration runs a script after any change to `data.csv`:

```json
{
  "hooks": {
    "FileChanged": [
      {
        "matcher": "data.csv",
        "hooks": [
          {
            "type": "command",
            "command": "/path/to/normalize-line-endings.sh"
          }
        ]
      }
    ]
  }
}
```

The script must be executable. It receives JSON on stdin and takes the changed file's absolute path from the `file_path` field, for example with `FILE=$(jq -r .file_path)`.